Conversation history piles up, because each turn's input contains all previous turns plus the new user message. Once that input alone outgrows the model's context window (up to 1M tokens, depending on the model), the Claude API refuses the request. This rule has no model exceptions: older and newer Claude models alike respond with a 400 `invalid_request_error` whose message reads "prompt is too long".